`anthropic_beta_rbac_group` is a resource in the Anthropic Terraform provider, whose code lives in the GitHub repository anthropics/terraform-provider-anthropic. It manages an RBAC Group (a group used for role-based access control) in an Anthropic organization as code. The provider is in public beta: it is beta pre-release software, and Anthropic warns that as development continues there may be breaking changes that require updates to a configuration.